**Changing Claude's communication while keeping its coding instructions**

By default, a custom output style in Claude Code leaves out the built-in software engineering instructions that the full system prompt contains. That suits a style that makes Claude a writing assistant or data analyst, but not one that only alters how Claude communicates while it keeps coding. To have those instructions stay alongside the style, add one line to the file's YAML frontmatter. Only the full system prompt has this section to keep. The field, `false` unless set, is `keep-coding-instructions`:

```yaml
keep-coding-instructions: true
```